Putting "official" beside "Anthropic" or "Claude" is off limits when registering a product for Linked billing (beta), and so is starting with either word or something resembling it. Mentioning Claude later is fine, as in "Example Analytics for Claude", where the product comes first. That order suits the audience, because customers see this text when they approve the app. These rules govern the **Name** entered while creating the OAuth app in the Claude Console.